Renovating an old Maryland warehouse into apartments will take more money than one lender offers, so a small developer has to combine several sources. The Find Funding feature of Maryland Community Compass, the state's free neighborhood development platform, helps assemble such a capital stack, the set of funding sources behind a single project. It offers three ways to work through its programs: full-text search, filters, and profile-based recommendations. Claude reaches the platform through its MCP server, the connection that supplies read-only tools, and the funding-related tools there include these:

```
search_funding
recommend_programs
get_program_details
```

With the platform added to Claude, the developer can ask about grants, loans, tax credits, or technical assistance for the project. The server requires no authentication, though requests must come from a US-based network.